# Worked example: preparing two discussion rooms with the Zoom Windows Meeting SDK

A host wants two breakout rooms of no more than 10 people each, with one participant placed in a room ahead of time. The calls below come from the breakout rooms example in the Zoom plugin of Anthropic's knowledge-work-plugins repository. The host receives the Creator role (`IBOCreator`) and typically also holds the Data role (`IBOData`), which reads room and user information. "BO" means breakout room.

First come the rooms and the size cap, which is part of the `BOOption` settings struct.

```cpp
bool success = creator->CreateBO(L"Discussion Room 1");
success = creator->CreateBO(L"Discussion Room 2");

BOOption option;
option.IsUserConfigMaxRoomUserLimitsEnabled = true;
option.nUserConfigMaxRoomUserLimits = 10;
success = creator->SetBOOption(option);
```

`CreateBO` adds one room per call. The batch alternative is `creator->CreateGroupBO(roomNames)`, whose argument is an `IList<const zchar_t*>*`, and both methods return a bool for success. The cap uses two fields: one enables the limit and the other holds the number.

Preassignment happens before the rooms start. Because `AssignUserToBO` expects IDs instead of names, the participant's name has to be looked up among the unassigned users.

```cpp
IList<const zchar_t*>* unassignedUsers = data->GetUnassignedUserList();
const zchar_t* userId = nullptr;

for (int i = 0; i < unassignedUsers->GetCount(); i++) {
    const zchar_t* uid = unassignedUsers->GetItem(i);
    if (wcscmp(data->GetBOUserName(uid), userName) == 0) {
        userId = uid;
        break;
    }
}
```

A matching loop over `data->GetBOMeetingIDList()` finds the room ID: it fetches each room with `GetBOMeetingByID(rid)` and compares `GetBOName()` with the target name. If either lookup finds nothing, the plugin's function logs an error and returns. Otherwise it finishes with `creator->AssignUserToBO(userId, roomId)`.